**`context_windows[]` and `speeds[]` in the Claude Enterprise cost report**

`context_windows[]` and `speeds[]` are two optional filters of `GET /v1/organizations/analytics/cost_report`, the Claude API's legacy cost report for Claude Enterprise plans (scope `read:analytics`). The first selects context-window pricing tiers and accepts `0-200k` or `200k-1M`. The second selects the inference mode and accepts `fast` or `standard`. For a value per tier use `group_by[]=context_window`, and for a value per mode use `group_by[]=speed`.

```
GET /v1/organizations/analytics/cost_report?starting_at=2026-03-01T00:00:00Z&context_windows[]=200k-1M&speeds[]=fast
```